**My eval is noisy. Won't good enough changes still show up?**

*I figured that if my prompt edits for our Claude app are strong, the gains will come through after several rounds even on a noisy eval. Right?*

Not if the noise is too large. Compare the eval's noise floor (the paired-difference confidence interval half-width at your current cases × reps) with two values: the headroom, which is ceiling minus baseline, and the smallest improvement you would act on. If the noise floor exceeds either one, a hill-climbing loop of edit, re-run and compare cannot show a real in-scope win, however good the changes are. Fix this before the loop starts instead of discovering it five rounds in. Your options are more reps, more cases, or a finer-grained metric.